**Telling an allowlist block from a blocklist block in Claude Code**

A "blocked by enterprise policy" refusal for a plugin marketplace source can come from a list of permitted sources or from a list of forbidden ones. The rest of the message shows which. Seeing `Allowed sources: <list>` means the source is missing from the organization's list of permitted sources, the managed setting `strictKnownMarketplaces`. The list of forbidden sources is a separate managed setting named `blockedMarketplaces`, and it isn't the cause in that case.